An engineer on a tabletop-game narrator app has a small script that fires one standalone Claude API request repeatedly and averages the wait. She wants to use it to judge whether sending only new messages is worthwhile.

The script can't evaluate a message thread. A thread lets each call after the first omit the earlier conversation, and each of those follow-up calls, called continues, needs the last response's ID. Isolated requests never form that chain, and the first call is one a thread doesn't speed up.

The measurement has to cover whole conversations, either on an eval (a fixed set of test tasks) or in the application's own timing. She should run full game sessions in two versions, one with `thread` and one without, with prompt caching on in both. A thread caches nothing, so equal caching keeps the comparison about the thread alone.